The finance lead at a small coffee roastery, Helen, has a question for her marketing colleague Tomás. He wants automatic follow-ups for new subscribers, for shoppers who leave items in their baskets, and for past customers who stopped ordering. She wants to know whether these will bring extra orders and real profit to their BigCommerce store.

Both needs appear in the Claude marketplace listing for the plugin BigCommerce Sales & CRO - Automations.app. It can be used to plan welcome, abandoned cart, and win-back automations, and to measure incremental orders and profit.

Tomás's three audiences line up with the three types: welcome for new subscribers, abandoned cart for unfinished baskets, and win-back for lapsed customers. Helen's question concerns the measurement, where incremental means orders and profit added on top of what would have happened anyway.